Four terminal tabs are open on Aisha's screen, each running an AI coding session on her fintech app. She has just typed a question into the wrong one, and another sat waiting for her input through lunch.

The Claude Code team at Anthropic has habits for staying oriented across parallel Claude Code sessions, each in its own git worktree (a separate working directory for the same repository):

- Name the worktrees, as in `claude --worktree my_worktree`.
- Set up shell aliases such as `za`, `zb` and `zc` to jump between them.
- Color-code the terminal tabs.
- Enable terminal notifications to know when any Claude needs attention.

Many engineers also keep a dedicated "analysis" worktree used just for reading logs and running queries. For Aisha, names and colors address the wrong-tab mistake, and notifications address the stalled session.